So that changes can require the user's confirmation, one Claude marketplace plugin labels each of its tools in one of three ways: read-only, writing, or deleting and sending. Its maker also says that Claude's access is limited to acting as the user, after a sign-in through the OAuth authorization standard, with the permissions and workspace rules the user already has. These access controls are claims from the listing of PaperOffice, a document management plugin.